Sorting an inbound NDA as green, yellow or red lets a legal team separate standard paper from agreements that contain exceptions. Claude Cowork users don't have to build that screen from scratch, because the Commercial Legal plugin includes a skill already structured for it. The same skill also checks vendor agreements and SaaS subscriptions against the standard positions in the team's playbook. Its name is /review.